**Timeline: forty-eight hours in the life of a temporary Claude file**

A conference app lets attendees ask Claude about the event program, a PDF that matters for two days only. The app stores it with the Files API through the Python SDK (0.124.0 or later, `client.files`, no beta header).

**Hour 0.** The program is uploaded with a lifetime of 172,800 seconds.

```python
import anthropic
from pathlib import Path

client = anthropic.Anthropic()
program = client.files.upload(
    file=Path("program.pdf"),
    expires_in_seconds=172800,
)
print(f"Expires at: {program.expires_at}")
```

`expires_in_seconds` is measured from this moment. It has to be a whole number no smaller than 3,600 (1 hour) and no larger than 7,776,000 (90 days). `program.expires_at` reports when the file expires.

**Hour 1.** The venue map is uploaded without the parameter. Its `expires_at` is `None`, the value that marks a file with no expiry. Had the request sent the older `files-api-2025-04-14` header, `expires_at` would have come back only for a file with an expiry set.

**Hour 30.** The organizers add a third day. The expiry on `program` was settled at upload, and no later change to it is possible.

**After hour 48.** The program has expired, and a Messages API request that still references `program.id` now fails. The map is unaffected: files persist until they are deleted or reach their optional expiry, so it stays until the app deletes it.

One caution applies to the whole sequence. Expiry is not a control that guarantees deletion, and anyone planning to depend on it for data handling should first read the File expiration topic in the Files documentation.